Cache diagnostics helps Claude API developers fix the root cause of a prompt cache miss instead of guessing at it. The feature compares two consecutive requests and reports where they diverged: the model, the system prompt, the tools or the message history. It is useful because the cache can be invalidated silently by small edits, such as reordering a tool, interpolating a timestamp into the system prompt, or changing an earlier message.